**Any numbers on AI adoption inside Vanta?**

Vanta's Claude case study gives two. Internal developer adoption of AI tools grew 113% in 2 months, and the team's Slack channel for AI experimentation grew from 30 to more than 130. Both figures describe Vanta's own staff and are separate from the over 10,000 customers who use its trust management platform. The case study says Vanta's success with Claude drove this internal adoption. It also reports that Vanta's developers became more productive using Claude 3.7 Sonnet with Cursor, after a period in which the team, according to VP of Engineering Iccha Sethi, was skeptical of code generation tools.